**Lint messages that say what to write instead**

An airline's crew-rostering team maintains a checker for the JSON request templates that its Claude services use. They want it to catch outdated remote-server settings and print the right replacement for each.

Those templates use the MCP connector, the beta Messages API feature for remote Model Context Protocol (MCP) servers. Three fields from the deprecated `mcp-client-2025-04-04` version need rules. All of them move to an MCPToolset, the `mcp_toolset` object used from `mcp-client-2025-11-20`:

| Deprecated field | Type | Replacement |
| --- | --- | --- |
| `tool_configuration` | object | An MCPToolset in the `tools` array |
| `tool_configuration.enabled` | boolean | `default_config.enabled` |
| `tool_configuration.allowed_tools` | array | The allowlist pattern with `configs` |

An old `enabled: false` maps directly to `default_config.enabled: false`. The third rule deserves a longer message: an allowlist sets `default_config.enabled` to `false` and enables each named tool in `configs`, for example `"tool1": {"enabled": true}`, even if the old `enabled` was `true`.